**What do I need installed for Anthropic's browser automation demo, and how do I set it up?**

The `browser-use-demo` quickstart requires Docker and Docker Compose on your system, plus an Anthropic API key. Setup has two steps. First, clone Anthropic's `claude-quickstarts` repository and change into the demo's directory:

```bash
git clone https://github.com/anthropics/claude-quickstarts.git
cd claude-quickstarts/browser-use-demo
```

Second, create your environment file by copying the example that ships with the demo:

```bash
cp .env.example .env
# Edit .env file and add your ANTHROPIC_API_KEY
```

Open the new `.env` file and put your key in `ANTHROPIC_API_KEY`. With that done, the demo is ready to be started with Docker Compose.